**`connector_requests()`: retrieve and list (Anthropic Rust SDK, beta)**

`client.beta().organization().connector_requests()` is the beta resource for an organization's connector requests in the Anthropic Rust SDK. `retrieve(ConnectorRequestRetrieveParams)` calls `GET /v1/organizations/connector_requests/{directory_connector_id}` and returns a `BetaConnectorRequest`. `list(ConnectorRequestListParams)` calls `GET /v1/organizations/connector_requests` and returns `Page<BetaConnectorRequest>`. The path segment that selects an individual connector request is `directory_connector_id`.

```rust
// params: ConnectorRequestRetrieveParams; returns BetaConnectorRequest
client.beta().organization().connector_requests().retrieve(params).await
```